A developer who holds a first-party key from the standard Claude Console at platform.claude.com cannot use it against the Claude Platform on AWS endpoint. Keys for that endpoint come from AWS, and their management happens there as well, outside the Claude Console. To obtain one, open the AWS Console and use the **Generate a key** button found under **Claude Platform on AWS → API keys**.